**Q: How does the oncall-kit example handle a credential that half works? Our tooling tends to report those as fine and move on.**

The fictional run1-webshop example in anthropics/oncall-kit records the partial failure as a gap rather than papering over it. Its read-only pager key can read incidents but gets a 403 when listing services, because the key lacks service scope. `STACK.md`, the file that maps capabilities to connections, states the problem under "Gaps":

```
- `pager` service listing 403s → routing tree uses Slack group handles, not
  pager escalation policies. Fix: scope the key, then regenerate this file.
```

The entry gives the consequence, which is that the routing tree uses Slack group handles instead of pager escalation policies. It also gives the fix: scope the key, then regenerate `STACK.md`.